In Anthropic's `k12-lesson-plan-creation` skill, the closing message leads with a bolded offer to print a set of materials under one condition: the lesson's Materials list names equipment the classroom has that a paper version can stand in for. The examples are coins, blocks, dice and a hundred chart. Anything whose content the lesson itself wrote, such as word cards, a source excerpt or a sorting mat with the lesson's categories, already ships with the package.